**Which MCP servers are the official ones, and where's the code?**

Seven Model Context Protocol (MCP) reference servers are current. A reference server is an official example that demonstrates core MCP features and SDK usage. They are:

- Everything
- Fetch
- Filesystem
- Git
- Memory
- Sequential Thinking
- Time

All seven have their source code in the `modelcontextprotocol/servers` repository on GitHub, each in its own folder under `src/`. The folders are `src/everything`, `src/fetch`, `src/filesystem`, `src/git`, `src/memory`, `src/sequentialthinking` and `src/time`. Note that the Sequential Thinking folder name is one word with no hyphen. The Git server's code, for example, is at `https://github.com/modelcontextprotocol/servers/tree/main/src/git`.